Nia is setting up automated checks for a fork of Anthropic's `commerce-agents` repository and has no API key available on the build machine. She wonders whether the merchant agent's runtime tests will fail without one.

They run without any credentials. The tests for `merchant_agent_runtime`, the merchant agent's turn loop on the Messages API, script the model with `commerce_common.testing.FakeClient`, a stand-in for the real client:

```bash
pytest merchant-agent/runtime-messages-api/tests
```

Credentials matter when the agent runs for real. The runtime's default client reads `ANTHROPIC_API_KEY` from the environment, or alternatively a token and base URL. Nia can therefore leave the key off the build machine and set it only where the deployed staff portal's server runs.